At the start of every Claude Cowork task, a graduate student types the same instruction asking Claude to browse in its own panel and stay out of her Chrome window. She would like to set this once.

The **Preferred browser** setting does that. It chooses between Cowork's two ways of using the web: the built-in browser, which opens in the side panel of the Claude Desktop app, and Claude in Chrome, the extension that works in her own Chrome browser. To change it:

1. Open the Claude Desktop app and go to **Settings > Cowork**.
2. Under **Preferred browser**, choose "Built-in browser" or "Chrome (Claude in Chrome)".

She picks "Built-in browser". Claude then uses the preferred browser for web tasks unless she asks it to use the other one. The default can be switched at any time.